**Q: I want video calls inside my product, but with our own look and layout instead of Zoom's. Does the Zoom plugin for Claude cover that?**

Yes. The partner-built Zoom plugin, which lives in Anthropic's knowledge-work-plugins repository on GitHub, includes a custom video use-case guide for this case. It describes building fully branded video applications with the Zoom Video SDK. You supply the interface, the branding and the user experience, and Zoom's infrastructure carries the video underneath. The guide sums up its aim as building "fully branded video experiences with complete UI control."

The plugin is organized into skills, and the custom video guide names one skill as primary for this work: zoom-video-sdk.